A screenshot in a public bug report from a travel-itinerary startup shows a full secret used for Claude's Compliance API. The developer needs to contain it and learn what it was used for.

For a leaked Compliance Access Key or Admin API key, the response is to delete it immediately, audit the Activity Feed, and rotate any downstream credentials it could reach. Using another key with `read:compliance_activities`, the developer narrows the feed:

```
GET /v1/compliance/activities?activity_types[]=compliance_api_accessed
```

Matching on the key happens client-side, here in Python, where `activities` holds the returned activity objects and `leaked_id` is the key's `api_key_id`:

```python
hits = [
    a for a in activities
    if a["actor"]["type"] == "api_actor"
    and a["actor"]["api_key_id"] == leaked_id
]
```

An empty `hits` list does not prove the key went unused. Some Compliance API calls leave no activity in the feed, even when they succeed.